A database-migration assistant has learned how its team likes code written, but those preferences sit among leftover remarks about bugs fixed once and never seen again. The developer has the notes' ID, two useful past conversations, and a Python script waiting for one call.

That call creates a dream, the Claude Managed Agents job (research preview on the Claude API, access by request) that reads a memory store plus session transcripts and writes a reorganized store. With `client` as the Python SDK client:

```python
dream = client.beta.dreams.create(
    inputs=[
        {"type": "memory_store", "memory_store_id": store_id},
        {"type": "sessions", "session_ids": [session_a, session_b]},
    ],
    model="claude-opus-5-6",
    instructions="Focus on coding-style preferences; ignore one-off debugging notes.",
)
print(dream.id)  # drm_01...
```

`inputs` holds one `memory_store` entry and one `sessions` entry. `model` picks what runs the pipeline, here `claude-opus-5-6`. `instructions` is optional and steers the synthesis. The returned ID begins with `drm_`.